A graduate student inherits a colleague's half-finished protocol folder and tries to jump straight to the statistics part. An error appears instead of a draft.

In Anthropic's anthropics/life-sciences repository, Step 4 of the clinical-trial-protocol skill depends on earlier work and reports two kinds of problem. If `step_3_status` in `waypoints/02_protocol_metadata.json` shows that Step 3 is not completed, the error begins "Error: Step 3 must be completed first." and displays the current status. If required files are missing, the message is:

```
Error: Required protocol section files not found.
Expected:
  - waypoints/02_protocol_foundation.md (Phase 2 output)
  - waypoints/03_protocol_intervention.md (Phase 3 output)

Please ensure Phases 2 and 3 are completed before proceeding to Phase 4.
```

The student should check that both files exist and that `step_3_status` is "completed", then finish whichever earlier phase is outstanding.